The finance director of a token issuer is willing to let her team change TRES Finance configuration through Claude Code, provided nothing shifts without someone seeing it first. She asks what happens between a request and the actual change.

The tres-settings-management skill in the TRES Finance plugin lays out six steps for Claude to follow when changing organization settings:

1. Read the current values of the settings being changed.
2. Show the user a before/after comparison table.
3. Warn if any high-risk settings are involved.
4. Ask for approval.
5. Execute the mutation.
6. Confirm by showing the returned values.

The order places the mutation after approval, so her colleague sees the old and new values and any warning first. High-risk settings named by the skill include `costBasisStrategy`, `disableAutoCommit` and `skipCostBasis`.